The owner of a small bakery has a clear picture of the ordering app she wants, drawn on paper and described in a few paragraphs, but she has never programmed. She asks whether a description like hers could ever be enough.

Cognition CEO Scott Wu forecast that it could. In a Q&A with Anthropic, the head of the company that builds the AI software engineer Devin said software is "pretty quickly getting to a world" where people work with specs and diagrams of the product they want, and "English can be the source of truth of how we build software." A spec is a written description of what the product should do.

Wu found this exciting because, in his view, it means many more people will get the chance to build their own software. It was his forecast of where things are heading.